**Only my primary model actually makes async tool calls, so the backup models can be anything, right?**

That doesn't hold once a Claude Messages API request has the wait tool, a running result (a call reported as still working), or a late result (sent afterward for an earlier call). Any one of the three brings in the requirement.

For server-side fallback, every model that you list in `fallbacks` must support async tools. If even one doesn't, the request returns a 400 error.

Moving the logic into your own code doesn't avoid the rule. A model that you fall back to on the client side must support async tools too, so check each backup model for support before you add it to either path.